**Q: The other Managed Agents methods in the C# SDK set their beta header for me. So `Files.List` with just a `ScopeID` should show what the agent produced?**

`ScopeID` is a case where you supply a value yourself: it needs `managed-agents-2026-04-01` in `Betas`. To list what the agent wrote to `/mnt/session/outputs/`, pass the session's ID as the scope and page through the results:

```csharp
var files = await client.Beta.Files.List(new() { ScopeID = session.ID, Betas = ["managed-agents-2026-04-01"] });
await foreach (var file in files.Paginate())
    Console.WriteLine($"{file.ID} {file.Filename}");
```

The listing can trail the session by a few seconds once it goes idle. If a file you expect from the Claude Managed Agents session is absent, call `List` again.